A freelancer building a recipe app already has a photo of a dish encoded as a base64 string, a text form of the file's bytes. His question is where that string belongs in a request made with the Anthropic Python SDK.

Claude takes an image as a content block, one item in the `content` list of a user message. The block's `type` is `"image"`, and its `source` object states the encoding, the media type and the data:

```python
image_block = {
    "type": "image",
    "source": {
        "type": "base64",
        "media_type": "image/jpeg",
        "data": base64_string,
    },
}
message_list = [{"role": "user", "content": [image_block]}]
```

For `media_type`, the Claude Cookbook vision best-practices notebook (May 8, 2024) uses `image/jpeg` for .jpg files and `image/png` for .png files. His .jpg food photos take the first value, and a .png screenshot would take the second.